# Migration checklist: plumbing to reconsider after adopting the Anthropic Java SDK

Teams that previously called the Claude API through their own HTTP code often carry helper classes that the Anthropic Java SDK makes redundant. Check three of them.

**The retry wrapper.** The SDK already repeats a request after a connection error, a timeout, a 408 Request Timeout, a 409 Conflict, a 429 Too Many Requests or any 5xx server error, up to two times by default. One exception matters when comparing behavior: if the response includes `x-should-retry` (`true` or `false`), that header decides and the status code does not.

**The keep-alive task.** The SDK pings the API periodically so that the connection stays alive. This lessens the damage done by networks that close idle connections during a long request, and streaming remains worth considering for such requests.

**The page-fetching loop.** List results arrive in pages. The `autoPager()` method requests further pages as they are needed and hands over one item at a time. With the synchronous client, listing message batches returns a `BatchListPage`, and its auto-pager is an Iterable:

```java
import com.anthropic.models.messages.batches.BatchListPage;
import com.anthropic.models.messages.batches.MessageBatch;

BatchListPage page = client.messages().batches().list();

for (MessageBatch batch : page.autoPager()) {
    IO.println(batch);
}
```

Here `client` is an `AnthropicClient`, and the loop covers all batches on all pages. Old code that depends on page boundaries can move to the page-by-page methods `items()`, `hasNextPage()` and `nextPage()`. The sample uses the JDK 25 `IO.println`; earlier JDKs back to Java 8 use `System.out.println`.